Two database roles exist at a solar-panel installer: one owns the tables, and a narrower one, `agent_server`, is what its self-hosted Managed Agents servers connect as. The console lacks the page for reviewing its quoting agents' sessions, and the startup log says `lacks privileges`.

That message, or `could not be checked`, means the servers' database role needs privileges on the new tables for risk detection, the feature that flags high-risk sessions.

On Kubernetes, set `migrate.grantTo` in the values file to the role's name, and apply the change.

If you run the migration yourself, set `CMA_STORE__MIGRATE_GRANT_TO` to the servers' role, and run the command as the role that owns the tables:

```bash
CMA_STORE__MIGRATE_GRANT_TO=agent_server cma-server migrate
```

Restart the servers after the command finishes.